The workspace key is the legacy type of Claude Developer API key. It acts as no one, functions only inside the workspace where it was created, and stops working once that workspace is archived. For new integrations, pick a personal key or a service account key. Those two types are tied to an identity, so they can't outlive the person or service account that owns them.